**Handing a complex task from a command to a plugin agent**

A slash command in a Claude Code plugin can pass a large job to one of the plugin's agents by naming the agent in its prompt text. Anthropic's example requests a deep review of the user's target, written as the file reference `@$1`, from the code-reviewer agent, and notes that the Task tool is what launches that agent.

```markdown
---
description: Deep code review using plugin agent
argument-hint: [file-or-directory]
---
```

That frontmatter belongs to `commands/deep-review.md`, which the plugin-dev command-development skill presents under the name "Agent Integration".